**Leave the earlier turns alone**

The developer of a tabletop role-playing companion keeps long conversations with claude-fable-5-2. She wrote a cleanup function that strips reasoning blocks from the history whenever a refused turn moves to another model, assuming the new model couldn't use them.

That cleanup conflicts with fallback credit, the Claude API beta (`fallback-credit-2026-07-01`) in which a retry on a fallback model redeems the token from `stop_details.fallback_credit_token`. The retry must not remove `thinking`, `redacted_thinking` or `connector_text` blocks from earlier turns. The API handles those blocks itself.

Removing them also changes `messages`, one of the fields that must match the refused request, and a differing message is reported with the reason `body_mismatch`. She should skip the cleanup on these retries and resend earlier turns exactly as the refused request had them.